Claude via AWS AI Factories, the offering that places Claude models in a customer's own data center on AWS-operated infrastructure, will include three model families for its customers: Claude Opus, Claude Sonnet and Claude Haiku. Anthropic stated this in its announcement at AWS re:Invent and added a condition for a fourth name, saying that access to Claude Fable will vary by geography.